**Q: How does Anthropic's earnings-analysis skill guard against a report on a stale quarter?**

Its timeliness checklist makes searching a required step. In the anthropics/financial-services repository, the earnings-analysis skill of the earnings-reviewer plugin tells Claude to verify that all data comes from the latest quarter by searching for recent earnings. A second item reads "Did NOT rely on knowledge cutoff - actively searched for current data", where the knowledge cutoff is the point at which a model's training knowledge ends. The checklist also requires that no outdated information be included, and that the earnings release date fall within the last 1-3 months rather than being 6+ months old.